# Worked Example: Preparing a Client Pitch in Claude's Voice Mode

This example follows a consultant on a paid plan who uses voice mode in the Claude apps, as updated on July 23, 2026. It combines tasks that Anthropic suggests for the feature.

**Moving from text to speech.** The consultant last used Claude Opus in text chat. Voice mode defaults to the last model used in text chat, so it opens on Opus. Anthropic says this default lets a person move between voice and text without starting over.

**Testing the argument.** She talks through her pitch and asks Claude to find gaps in her logic. The exchange goes in turns: Claude listens, pauses to think and then responds. According to Anthropic, Claude in voice mode asks follow-up questions and builds on the speaker's thinking rather than handing over an answer.

**Rehearsing.** Next she practices the conversation and requests feedback on her communication style.

**Acting on the result.** Having settled on her approach, she asks Claude to turn the conversation into a one-pager in Canva. Canva is a connected tool, meaning a service she linked earlier in Settings > Connectors, which is found on the mobile, desktop and web apps. Claude asks for her permission before using it.

**Clearing the schedule.** The session has run long, so she asks Claude to push a meeting on her Google Calendar by 30 minutes. She could also ask it to summarize the emails she received today and draft responses to the most critical ones.